**Our portal already messages people about budget decisions, and now they hear twice. What's sending the second notice?**

Anthropic is. When a Claude Enterprise member's spend limit increase request (their ask for a higher limit) is approved or denied, Anthropic emails that member by default. Your portal's message arrives on top of that email.

To leave notification to your own system, pass `suppress_notification: true` when you resolve the request through the Spend Limits API. Both resolution calls accept it:

```text
POST /v1/organizations/spend_limit_increase_requests/{id}/approve
POST /v1/organizations/spend_limit_increase_requests/{id}/deny
```

Include the flag on each approve or deny call where you want the email held back; a call without it gets the default email.